**Q: I built against MCP tasks in the `2025-11-25` spec, where cancelling returned the task's state. Why does the extension only give me an ack?**

The experimental `2025-11-25` design had `tasks/cancel` return a task showing its state right after the cancellation attempt. SEP-2663, the MCP Tasks Extension proposal created 2026-04-27, reduces the response to an acknowledgment. Returning a task implies a synchronous read of task state, yet in many applications cancellation is asynchronous: a separate worker decides whether to honor it and when. The returned object would often just repeat what the next `tasks/get` shows.

The request is therefore a signal, not a state query. The `2025-11-25` feature is not wire-compatible with the extension. SEP-2663 is Final and preserved as a historical record, so consult the current MCP specification for binding requirements.